Claude apps gateway logs were improved in Claude Code 2.1.334 in three ways. The gateway writes fewer warnings when Postgres or an upstream is down. It writes no warning when a client disconnects before the reply starts. The audit rows for some refused requests now include the model; the changelog says "some," not all, of those refused requests.